The Smart Embed Event Contract is a reference file in the phone skill of the Zoom plugin, a partner-built Claude plugin for planning, building and debugging Zoom integrations. It sits in Anthropic's knowledge-work-plugins GitHub repository at `partner-built/zoom-plugin/skills/phone/references/smart-embed-event-contract.md`. The file has four parts: the core initialization and command messages of Smart Embed, the core event types that Smart Embed emits, field-level reliability notes, and practices for security and resilience.